**Prefix check failed. Claude API, async tools, preserved thinking. Likely culprits?**

Start by ruling out the async results themselves: a `status: "running"` result for a slow call and the late result that follows both pass the prefix check. Then look for code that modifies the conversation. These edits can fail the check:

- Adding the wait tool entry, or editing it.
- Editing a result that comes before a response containing a thinking block.
- After a compaction summary, dropping or editing a call that was still running at that point, or the latest result of that call before it.

Those three are examples, and other edits may fail as well, so widen the search if none of them matches. The effect of the failure differs from model to model.